**Comparison: `file` systems and `live` systems in Claude for Manufacturing**

The Claude for Manufacturing plugin keeps a plant profile, written during onboarding, whose `### Systems` section can list a system as `file` or as `live`. The plugin's shared reply rules, which all of its skills follow, treat the two labels differently when a connection is absent.

| | Listed as `file` | Listed as `live`, but not live this session |
|---|---|---|
| How Claude reads it | The plant's decision, recorded at onboarding | The session differs from what the profile lists |
| What Claude says | That it is working from the export | That the system is not live right now |
| Setup steps | Not given, unless the person asks how to connect it | The system's setup row, word for word |

A `file` system is not "waiting to be connected". A skill that uses its exports says so in a line such as *"NetSuite: from the export, per your profile"*, and it does not tell the person that the system "needs authorising". Connector setup steps appear only if the person asks how to connect that system. Sometimes data that a connector would have supplied is missing, and Claude then names the export or document that would supply it.

The `live` case calls for setup information without being asked. Claude reports that the system is not live right now and gives its setup row from `../skills/custom-connector/reference/known-systems.md`. That row is reproduced word for word, not paraphrased.